After a Claude API request has been built in Java, code may want to inspect the undocumented extras that were added through the builder's `putAdditional` methods. The Anthropic Java SDK keeps them readable on the finished params object. Extra headers are reached through `_additionalHeaders()`, extra query parameters through `_additionalQueryParams()`, and extra body fields through `_additionalBodyProperties()`. All three names start with an underscore.